**Writing a runbook for changing the model provider on self-hosted Claude Managed Agents. My draft is "edit settings, restart." What's missing?**

Two steps and one Docker Compose exception are missing. The complete sequence is:

1. Put the `inference:` block for the new provider in the server's settings file.
2. Give the server that provider's credential.
3. Restart your servers.
4. Check the provider.

The exception affects step 3. Restarting under Docker Compose doesn't reread `.env` or `docker-compose.yml`. If handing over the credential in step 2 changed either file, replace the restart with this command:

```bash
docker compose up -d
```

When neither file changed, the ordinary restart is the right step.